**Q: I stopped trusting the MCP percentages in Claude Code's `/usage`. I call a server once and it gets blamed for the whole session. Still true?**

That was the behavior before Claude Code v2.1.222: a single call to an MCP server caused every later request to be credited to that server, which inflated its percentage. From v2.1.222 on, a server's share includes only the requests that consumed one of its tool results.

You'll find these figures under Attribution in the plan usage breakdown that `/usage` shows on Pro, Max, Ultra, Team, and Enterprise plans. It splits your recent usage among skills, subagents, plugins, and individual MCP servers, giving each a percentage of the total.